The organization folder is where Safety Case files live in a customer-owned storage bucket for Enterprise Frontier Safeguards (EFS), a Claude Platform beta that keeps data in a bucket in your own cloud account. The folder is named after your Anthropic organization ID. Safety Cases are the cases that your own team reviews under EFS, and two of their paths look like this:

```
<organization ID>/review-cases/<id>.json
<organization ID>/review-responses/<case_id>.json
```